The `amount` and `list_amount` fields in a Usage and Cost Analytics API cost report by claude.ai project and project tag, a beta report for Claude Enterprise organizations, are decimal strings measured in cents. A row whose `currency` is `"USD"` and whose `amount` is `"86400.000000"` therefore represents $864.00 USD. Divide the parsed number by 100 to express it in dollars.